**Someone enabled one of our federation rules in another workspace, outside Terraform. I ran `terraform plan -refresh-only` with the Anthropic provider and saw nothing. Isn't that command supposed to reveal it?**

It does reveal it, under one condition. With the Anthropic Terraform provider, `terraform plan -refresh-only` shows a federation rule that someone enabled in another workspace only when no `terraform apply` has run since that change. Check whether you, a colleague or a pipeline applied in the meantime, because an apply after the change would explain the empty result.

To look for such changes regularly, run `terraform plan -refresh-only` on a schedule, the same one you use for `terraform plan` drift checks.